After two quiet weeks with no malformed tool calls, a developer at a bike rental company proposes deleting the code that checks what Claude sends to the rental system.

The check should stay. Strict tool use in the Claude Messages API (`strict: true` on a tool) makes input match the tool's schema, with three exceptions as of October 2026. Input can still fail to match after a refusal, when a response is cut off at `max_tokens`, or when an `enum` or `const` string comes back in different capitalization, such as `"Electric"` where the schema lists `"electric"`.

In Python, the same Pydantic class that generated the schema can check each call. Here `RentalRequest` is that class and `call.input` is the input Claude wrote:

```python
rental_request = RentalRequest.model_validate(call.input)
```